A QA tester named Priya kept picking the reconnect option over and over after Claude Code lost contact with her browser, yet Claude still had no way to open pages or click buttons. She suspected her test site was to blame.

The version of Claude Code is worth checking first. Claude Code's Chrome integration offers "Reconnect extension" in the `/chrome` menu to re-establish the link with the Claude in Chrome extension. Before Claude Code v2.1.290, however, "Reconnect extension" didn't restart a failed connection. Priya can see which version she has from her shell:

```bash
claude --version
```

If the number is lower than v2.1.290 and the browser tools don't come back after reconnecting, the fix is to update Claude Code. Selecting the menu option again on the older version won't restart the failed connection.